**Q: I'm new to trial coordination. The protocol template in the anthropics/healthcare repo separates side effects we ask about from ones participants just bring up. Where is the line?**

The terms are "solicited" and "unsolicited," and the line depends on how specific the prompt is. In the template of Anthropic's clinical-trial-protocol skill, an unsolicited adverse event occurs without any prompting or in response to a general question such as "Have you noticed anything different since you started the study; began the study intervention, etc." A solicited adverse event is one specifically asked about, such as "Have you noticed any dry mouth since you started the study medication?" An answer to a general question therefore still counts as unsolicited.